**Q: I've built agent tools for a while, and I'm adapting some to Anthropic's single-agent-loop-kit. As I read it, the kit wants a tool to hand back the underlying data rather than a digest of it. Correct?**

That's correct. The kit's tool spec template, `skill/templates/tool_spec.md`, defines its return field in one line:

```markdown
**Returns:** the raw data the agent needs, not a summary.
```

The line sets two conditions. The output is raw data, with no summarizing step in place of it, and the data is what the agent needs. When you fill in the spec, which happens before writing the tool's code, use this field to record that data. Messages for failed preconditions are specified separately, in the template's table of checks and returned messages.